**New here. I have a security question about MCP, and I'm not even sure which repo a report would belong to. Who can I ask?**

Ask the Security Interest Group in the `#security-ig` channel. In the Model Context Protocol (MCP) project, security questions that are not themselves a vulnerability report go to that group, and working out which repository to file against is one of those questions. The report itself goes elsewhere. Once you know the affected repository, open a private advisory on it at `github.com/modelcontextprotocol/<repo>/security/advisories/new`, putting the repository's name where `<repo>` is. Security issues must not be reported in public issues, discussions or pull requests.